**Q: Just checking before I start comparing files. In Deal Desk, the starter and the solution only differ in the API routes, right? I don't need to diff the UI?**

That's right. Between the `starter/` and `solution/` apps of Deal Desk, the Claude Managed Agents workshop in anthropics/cwc-workshops, only the route handlers under `app/api` differ. The UI, the `lib` code and the config are identical in both. To see every difference, run this from inside `solution/`:

```bash
diff -ru ../starter/app/api app/api
```

The same comparison works from the `production-ready-agent` directory that holds both apps:

```bash
diff -ru starter/app/api solution/app/api
```

Either command shows the implemented handlers against the starter's stubbed versions.